**What a runner does when it receives `SIGTERM`**

When a supervisor sends `SIGTERM` to a Claude Code self-hosted runner, new sessions are no longer accepted from that moment. The runner, which hosts cloud sessions for a self-hosted environment (public beta on Team and Enterprise plans), next starts shutting down gracefully, a procedure called a drain. If you want the runner to postpone that procedure instead of starting it on the first signal, Claude Code v2.1.238 and later offer a flag for the purpose: `--defer-shutdown-max-min`.